Per-step token totals that come out too high in a Claude Agent SDK app can come from counting one step more than once. Parallel tool use by Claude produces multiple assistant messages that report exactly the same usage, so summing all of them counts those tokens repeatedly. The repeats are recognizable because they share one message ID. The fix is to record the IDs already counted and skip duplicates, keying on `message.message.id` in TypeScript or `AssistantMessage.message_id` in Python.

```typescript
if (!seenIds.has(message.message.id)) {
  seenIds.add(message.message.id);
  totalInputTokens += message.message.usage.input_tokens;
}
```